**Q: I saw a Claude model described as a "Covered Model." What does that label mean?**

A Covered Model is a Claude model that Anthropic has designated as needing additional safeguards or other treatment. A model earns the designation when its capabilities are a substantial step up from prior generations and create elevated risk if misused. Examples of those capability areas are software engineering, agentic workflows, scientific reasoning, and cybersecurity.

Once Anthropic designates a model, it adds the model to its list of Covered Models, and a specific set of data handling, privacy, and access policies takes effect for it. Claude Fable 5.2 and Claude Mythos 5.2 are two models that carry the designation.